**Slow-changing memories can have long histories**

Consider two entries in one Claude Managed Agents memory store (beta): a task log that is rewritten constantly and a glossary that is touched once in a long while. The glossary might show change history reaching back beyond 30 days, even though 30 days is the stated retention period for each snapshot. Its few latest snapshots still count as recent, and the entry still exists. What preserves them is the rule that the recent memory versions (`memver_...`) of a live memory are always kept, whatever their age.